**Telling `sesrsc_` and `memstore_` IDs apart in a Bedrock session list**

An attached memory store shows up in a listing of Claude Managed Agents sessions on Amazon Bedrock as two IDs and a type tag. The ID prefixed `memstore_` names the memory store and sits in `memory_store_id`. The ID prefixed `sesrsc_` identifies the resource and sits in `id`. The tag is `"type": "memory_store"`. These small objects fill a session's `resources` array in the beta List Sessions (Amazon Bedrock) response. An empty array does not prove a session has no resources, because other kinds are hidden from the list; retrieving the session reveals them along with the remaining fields.